An agent can hold a tool and never use it, and it can craft items that are already in its inventory. The unused tool is `lookup()`, which arrives with the wiki MCP and goes uncalled when the prompt gives no nudge toward it. The needless crafting can follow from a from-scratch prompt that takes no account of the start_kit inventory. Anthropic's Agent Battle README presents both as lessons in agent composition that are worth discovering first-hand.